**400 error on Claude Opus 5 with thinking turned off and effort at `max`. Why?**

That combination isn't allowed. Claude Opus 5 has thinking, its reasoning before answering, switched on by default. You can disable it only when effort, the parameter that controls how much the model thinks, is `high` or below. A Claude API request returns a 400 error if it pairs effort `xhigh` or `max` with this setting:

```text
thinking: {"type": "disabled"}
```

There are two ways out. Keep `xhigh` or `max` and leave thinking on, or keep thinking disabled and drop effort to `high` or lower.